After a migration, a recipe site's usage parser finds no `results` field, and its chart shows days out of order with gaps. The parser was written for the legacy Usage and Cost API.

The legacy API returns `data` as time buckets, oldest first and including empty ones, each with a `results` list whose entries mix dimensions and metrics. Its `limit` counts buckets per page.

The Usage and Cost Analytics API (in beta) returns `data` as rows ranked by `order_by`. Each row has its own `starting_at` and `ending_at`, keeps dimensions in `group`, and keeps metrics in `usage` or `cost`. A combination with no usage or cost has no row, which explains the gaps. `limit` now counts rows per page, from 1 to 1,000 with a default of 20, so the page count depends on how many combinations have data. The parser should loop over rows directly.